# `daily-production-report`: Inside Chain 3 and Outside It

The Claude for Manufacturing plugin's `daily-production-report` skill can run in two settings. Chain 3 runs it overnight, so that the morning production report exists before anyone asks. It can also run outside that chain.

| Aspect | Inside Chain 3 | Outside Chain 3 |
|---|---|---|
| Lockout script, `pulse_compute.py` | Not run again if `morning-plant-pulse` already ran it | Run with `--safety-only`, never with `--out` |
| Stored day history from `morning-plant-pulse` | Available as an input | Not an input; history comes from the exports |

The lockout check, which finds the machines to lock out, uses this command:

```
python3 -I <this skill's folder>/../morning-plant-pulse/scripts/pulse_compute.py \
  --exports <export folder> --safety-only [--profile <profile_path>] [--diagnoses <folder of diagnosis records>]
```

In it, `profile_path` points to the plant profile, and `--profile` is dropped when the report is for a site other than the profile's default.

Overnight use shapes the design of the run. It is built to be safe unattended: it asks nothing, it reports its own gaps, and it is idempotent, meaning that a re-run rewrites the same report for that production day rather than creating a second one. The trigger that starts the overnight run belongs to the host, not the plugin, and for that reason the skill tells Claude never to tell a user that the report has been scheduled.

The report page is saved to `report-output/`, and the reply is a summary of about 150 words that names the page. When the skill is run alone, it never publishes, and it ends with the placement line, "save it over yesterday's".